An infrastructure engineer has put Claude Code inside a lightweight virtual machine and faces a puzzle. She doesn't want the machine to have any network card facing the outside, yet the agent has to reach APIs to do its job.

The Firecracker microVM approach for Claude Code and Agent SDK agents resolves this. The agent VM is given no external network interface. It communicates through `vsock`, short for virtual sockets, and all of its traffic travels over vsock to a proxy that runs on the host.

That proxy does two things before forwarding each request: it enforces allowlists of permitted destinations, and it injects credentials. Because the proxy sits on the host, outside the VM, the agent makes its calls without seeing the credentials themselves.